**Why Claude Code paused over an email address**

Tomás, a freelance web developer, asked Claude Code to test a newsletter signup form from the shell. Partway through, Claude Code stopped and asked him a question before it sent the request. The request contained the email address of the account he was signed in with, and he wondered whether something had broken.

Nothing had. Claude Code 2.1.317 (November 3, 2026) added a check that asks before a web or shell tool call sends the user's account email address to the network. A tool call is an action that Claude takes, such as fetching a page or running a command, and the check covered both the web kind and the shell kind.

Tomás reads the question and decides whether that address should go out. If he would rather test with a different address, he tells Claude which one to use.